`@vitejs/plugin-react` and `@vitejs/plugin-react-swc` are the two official Vite plugins listed in the README of the React + TypeScript + Vite template in anthropics/riv2025-long-horizon-coding-agent-demo, Anthropic's archived AWS re:Invent 2025 demo repository. Both provide Fast Refresh for React, and they differ in the tool underneath. `@vitejs/plugin-react` uses Babel for Fast Refresh, while `@vitejs/plugin-react-swc` uses SWC.